**I heard something changed with Claude API rate limits in late June 2026. What happened?**

On June 26, 2026, Anthropic announced two related changes for API accounts: Claude API rate limits were raised, and the usage tier system was simplified to three tiers. The announcement was titled "Higher API rate limits and three simpler usage tiers." A usage tier is the level an organization sits at, and the tier determines its rate limits. The three tiers are Start, Build, and Scale. Alongside the higher limits, Claude Sonnet and Claude Haiku were given the same limits as Claude Opus at every tier.